**The 456-day lookback and 31-day span**

The lookback of Claude's beta Usage and Cost Analytics API is 456 days: `starting_at` must fall within that window and must also be on or after January 1, 2026. The span of one request is capped at 31 days, so a longer period is fetched as several requests. These bounds are new for migrating code, since the legacy Usage and Cost API accepted any date range and paged forward bucket by bucket.